No clock starts on the API side when an application tells Claude that a build is still running, and no connection stays up until the build ends. The waiting is done by the application, which sends the result once it has one. This is how async tools work on the Claude Messages API: for a call marked `status: "running"`, the API neither measures a timeout nor holds a connection open through the wait.